**Q: Lucid connector for Claude: any tools dedicated to particular diagram types?**

The Lucid connector's tool list in the Claude marketplace includes four tools whose names point to a specific kind of diagram:

```
lucid_create_erd
lucid_create_mind_map
lucid_create_org_chart
lucid_create_sequence_diagram
```

Going by the names, `lucid_create_erd` makes an ERD (entity relationship diagram), `lucid_create_mind_map` makes a mind map, `lucid_create_org_chart` makes an organizational chart, and `lucid_create_sequence_diagram` makes a sequence diagram. These four sit alongside the connector's more general creation tools, such as `lucid_create_diagram_from_specification`, whose name does not tie it to one diagram type.